# Practice problems: diagnosing Claude Tag API responses

Each problem uses the Claude Tag API, a beta open only to Claude Enterprise organizations, with `anthropic-beta: experimental-claude-tag-2026-10-21` sent. Codes come from `error.details.error_code`. A Bundle holds repositories, plugins, credentials and domain entries.

**Problem 1.** An update to a channel's settings returns `404` with `environment_not_found`. Should you look up the channel's ID again?

*Answer.* No. The code refers to `settings.environment_id`, which names no environment or runner pool that the organization can use here. Correct the setting and leave the path ID alone. The other settings and channel errors have status `400`; this one alone has `404`.

**Problem 2.** A channel has no `enabled` value of its own, yet removing it returns `400` `slack_channel_enabled`. Why?

*Answer.* An inherited setting turns Claude on there. Set `enabled` to false on the channel, and then remove it. Only an organization under a restricted compliance configuration, such as zero data retention, can remove a channel while Claude is on in it.

**Problem 3.** Adding 30 plugins to a Bundle in one request fails with `503`. A fresh read shows only the 4 original plugins. A colleague suggests requests that each hold just 5 new plugins. What is wrong?

*Answer.* Splitting is right, but each request replaces the list. The first should carry the 4 current plugins plus 5 more, and the next those 9 plus 5 more.

**Problem 4.** Updating a domain entry returns `403` `remote_sessions_not_enabled`. Would adding a repository work?

*Answer.* No. The organization isn't enabled to run Claude's sessions in the cloud. That blocks adding repositories or plugins, and adding or updating credentials or domain entries. Ask the Anthropic account team what the organization can change.